The request said `claude-sonnet-5-5`, yet Claude Sonnet 5 wrote the reply. For a Claude API request that included `fallbacks`, a safety classifier refusal can move the work to a different model, and the developer may not have anticipated which one. Default routing, for example, skips models that don't support async tools when the request uses them. This symptom, an answer from a model other than the expected one, is a recognized troubleshooting case for server-side fallback, a beta feature.